**How does agentic coding change who we hire?**

Anthropic's article on the benefits of agentic coding argues that hiring strategies shift away from hunting for rare combinations of expertise. Its suggestion is that an organization can hire people with strong fundamentals and let AI coding agents bridge the gaps in specialized knowledge. The consequence, as Anthropic describes it, is a team able to take on diverse projects with confidence, without needing specialist developers for every technology stack. This follows from the article's broader claim that agents make work needing deep expertise achievable whatever a developer's specialization.